**Where do the user and the amount live on a row from `analytics.cost.list` in Python? I only know `user_cost_report`.**

They moved one level down. In the beta Usage and Cost Analytics API, every row has its own `starting_at` and `ending_at`, dimensions sit under `group`, and metrics sit under `usage` or `cost`. With the legacy Claude Enterprise call `client.beta.organization.analytics.user_cost_report.list(...)` you read `row.actor.user_id` and `row.amount`. The equivalent now is:

```python
import anthropic

client = anthropic.Anthropic()

rows = client.beta.organization.analytics.cost.list(
    starting_at="2026-09-01T00:00:00Z",
    ending_at="2026-10-01T00:00:00Z",
    actor_types=["user_actor"],
    group_by=["actor"],
    limit=100,
)

for row in rows:
    actor = row.group.actor
    if actor is not None and actor.type == "user_actor":
        print(actor.user_id, row.cost.amount)
```

The check confirms that the actor (the identity behind the usage) exists and is a user before `user_id` is read.